**`sso_region` and Claude Code on Amazon Bedrock**

`sso_region` is the value in an AWS SSO profile that names an IAM Identity Center region. When Claude Code authenticates to Amazon Bedrock with an SSO profile, it requests its role credentials from that region. The value doesn't have to match the region where you run Amazon Bedrock, so there is no need to edit it just because the two differ.